The post-migration logout and login on Claude Enterprise serves two purposes. It refreshes the Claude experience, and it ensures that legacy settings are not cached. The migration in question is Anthropic's replacement of Standard and Premium seat types with one usage-based Claude Enterprise seat, and all employees in the organization should log out and back in once that change is complete.